**Q: My MCP connector for Claude only works once you log in to our product. If Anthropic takes it into Verified review, how do the reviewers get in?**

They ask you. When a connector that needs sign-in is escalated to Verified review, an Anthropic reviewer emails you, the connector's author, to request test access. Verified review is the slower, higher-touch review in which reviewers run a functional test of each tool. The escalation itself is assessed automatically, for directory listings flagged as highly useful to Claude users. The default path is different: a submitted server is scanned automatically for policy compliance and approved as a Community connector.